When the same file is needed in several Claude API calls, such as a manual that many requests to Claude draw on, a developer can upload it to the Claude API and manage it there. The relevant endpoints are `POST /v1/files` and `GET /v1/files`, both under the base URL `https://api.anthropic.com`. Uploading and managing files for use across calls is the job of the Files API.